**Can Claude Code show my terminal prompt, and maybe what the session costs?**

*I miss my shell prompt when I'm inside Claude Code. Can I add it, and can it know about cost or a huge context?*

The customizable status line covers this. It arrived in Claude Code 1.0.71 on August 7, 2025, as a way to add your terminal prompt to Claude Code, and you set it up with the `/statusline` command. Two later releases gave the status line more input to work with. Version 1.0.85 (August 19, 2025) added session cost info to the status line input, and version 1.0.88 (August 22, 2025) added `exceeds_200k_tokens`. On 1.0.88 or later, you have a version that came after both additions.